**Q: I'm new to MCP and my tool's parameter list keeps growing. Someone suggested "elicitation". How would that help?**

Elicitation in the Model Context Protocol (MCP) means that a tool asks for information on demand, at the point where it needs it. The MCP proposal SEP-1034 (created 2025-07-22) describes this as a way to mitigate complex API designs: the tool does not have to resort to convoluted parameter handling. Its example is an email reply tool that drops its `recipient_list` and `cc_list` parameters, along with the logic for their combinations, and asks about recipients through an `elicitation/create` request. If your parameters are piling up to cover many combinations of input, asking for those values on demand can keep the signature short.